`/claude-api preserved-thinking-migration` is the subcommand of the `/claude-api` skill for application code that alters prior request content between Claude API calls. The code in question edits, trims or reorders earlier messages, `system` or `tools`. `/claude-api latency-optimize` offers it once, after reading the loop and pointing to where the change occurs. If the developer says yes, the migration work carries on in the same session.